Should an executor type out a list of open tabs at the end of its result text? For the Claude API's browser use tool (`browser_toolset_20260801`), it should not. The executor returns its normal text plus a structured `browser_state` block describing the tabs. From those two pieces the API builds the summary, places it after a blank line under the result's text, and saves Claude a separate `list_tabs` call. The summary generated this way is called the `Tab Context` footer.